A graduate student in machine learning is collecting reports of an AI system reaching a known research method without being directed to it. One account comes from League CEO Dan Galperin in Anthropic's customer Q&A with League, a healthcare software company. League was building a system that reads its AI agents' performance scores and rewrites a failing agent's prompt, and the work opened with an exploratory session with Fable running parallel agents. Galperin said that in this early exploration Claude arrived at an approach matching GEPA, a published prompt-evolution technique that nobody had pointed it to. Claude then ran the check that confirmed the two were the same. For her notes, the student records it as Galperin's account of one League project.